**Delegating work to a separate assistant from a Claude Code plugin**

A plugin can give Claude a helper for a task such as security review, one that follows its own instructions in its own context window. The author writes one Markdown file per helper, with frontmatter that names it and says when to use it, followed by a body that acts as the system prompt:

```markdown
---
name: security-reviewer
description: Reviews code changes for security issues. Use after edits to authentication or input handling.
model: sonnet
---

You are a security reviewer. Read the changed files and report injection, authentication, and secrets-handling risks.
```

Claude Code calls this helper a subagent, and its file goes under the plugin's `agents/` folder.